**Terraform stops on a region mismatch when setting up an S3 bucket for Enterprise Frontier Safeguards. Why?**

The Amazon S3 Terraform setup file for Claude Platform's Enterprise Frontier Safeguards (EFS) puts a precondition on the bucket resource. It compares the region of your AWS provider with the `region` variable, and if the two differ, the apply stops with nothing changed. Set `AWS_REGION` and `region` to the same value: the region you applied in before or, on a first apply, the region in the Claude Console's command. With no command from the Console, use us-east-1, which Anthropic recommends.

```bash
AWS_REGION=us-east-1 terraform apply -var "bucket_name=<bucket name>" \
  -var "organization_id=<organization id>" -var "region=us-east-1"
```

If the bucket is for one customer of a company that offers Claude to its own customers, also pass that customer's `user_profile_id`.